**Q: I can't find the call that creates a data controls object for a Google Cloud project in the Claude API. Do I have to make one before I update it?**

No such call exists, and you don't need one. Your organization has one `BetaGoogleManagedProjectDataControls` object for each Google Cloud project that it has proved it owns. You can read that object and update it, but you can neither create nor delete it.

The object holds the project's encryption key and storage bucket settings for Claude on Google Cloud's Agent Platform, with keys and buckets set for each region. The beta endpoint Update Google-Managed Project Data Controls, `POST /v1/organizations/providers/google/projects/{project_number}/data_controls`, changes those settings and returns the object in its response.